If the data you need will still be available from the Compliance API when you need it, fetch it on demand and skip the duplicate store. The choice changes when a requirement outlasts availability. Examples are an audit horizon over 6 years, a retention period shorter than your obligation, a legal hold on content that may be deleted, Claude Tag session transcripts that must survive channel or Slack workspace removal, and a possible hard-delete. Those situations call for export-and-archive, meaning a copy kept in your own archive.